**The code connection for Claude Tag bug fixes**

A code connection, with GitHub as the example, is the connection that Claude Tag requires in a Slack channel in order to fix bugs there. It serves two purposes: Claude uses it to read the repository, and Claude uses it to open draft pull requests, which are proposed code changes opened for review. Confirm that the channel has this connection before pasting a bug-fix prompt addressed to `@Claude`. If it is missing, an admin can add it.